# Worked example: one shell command, two models

An administrator runs Claude Desktop on 3P 19.39161.1 with Amazon Bedrock and offers two models: Claude Sonnet 4.5 and the inference profile `us.anthropic.claude-sonnet-5`. A user works in the Claude tab in **Manual** mode, and Claude's main conversation wants to run a shell command. The outcome depends on the model and on `builtinToolPolicy`, the configuration key in which `Bash` can be set to `"ask"`.

**On `us.anthropic.claude-sonnet-5`,** the session asks the inference provider to review the command.

| Review result | Default policy | `Bash` set to `"ask"` |
| - | - | - |
| Flagged | The command doesn't run, and the user isn't asked. | The command doesn't run, and the user isn't asked. |
| No verdict | The command runs, unless Claude refuses it. | Claude asks the user first. |

The refusal in the second row can occur when the request's content prevented the review. A request that was too long is one example.

**On Claude Sonnet 4.5,** the main conversation doesn't ask for a review and sends no session details for one. Nothing from the provider flags the command, so `builtinToolPolicy` alone decides, for this command and every other. The same holds for the rest of the earlier models: the Claude 3 models (including 3.5 and 3.7), Claude Opus 4 and 4.1, and Claude Sonnet 4.

The policy therefore has a different reach on the two models. On Claude Sonnet 4.5 it settles all commands in the main conversation, while on `us.anthropic.claude-sonnet-5` it settles those left without a verdict and doesn't bring a flagged command to the user.